Diego is building an internal change log for an engineering company's IT team. To print lines such as "company login now required on the Console", he stores a snapshot of the sign-in settings and compares it with the next one, which breaks whenever a snapshot is lost.

The snapshot is unnecessary. In the Claude Compliance API feed (`GET /v1/compliance/activities`), the `org_domain_sso_enforcement_updated` activity reports a change to a verified domain's single sign-on (SSO) requirement with four booleans. `claudeai_sso_enforced` and `console_sso_enforced` say whether SSO is required on claude.ai and on the Console after the change. `previous_claudeai_sso_enforced` and `previous_console_sso_enforced` say whether it was required before.

```json
{
  "type": "org_domain_sso_enforcement_updated",
  "domain": "example.com",
  "previous_claudeai_sso_enforced": true,
  "claudeai_sso_enforced": true,
  "previous_console_sso_enforced": false,
  "console_sso_enforced": true
}
```

In this excerpt, the Console began requiring SSO and claude.ai stayed as it was. Diego compares each pair and writes a line for any pair that differs.